**Self-check exercises: types and setters in the Claude API Rust SDK**

Each exercise concerns the `anthropic` crate, which is in beta and may change its interface in a minor release. `params` is a `MessageCreateParams` and `client` comes from `Client::from_env()`.

**Exercise 1.** A style guide held in `long_system_prompt` is sent on every request. Mark it as a prompt cache breakpoint.

*Answer.* Wrap it in a text block, attach the cache control to that block, and pass the block as the system array:

```rust
use anthropic::types::messages::{CacheControl, TextBlockParam};

let system = TextBlockParam::new(long_system_prompt).cache_control(CacheControl::ephemeral());
let message = client.messages().create(params.system([system])).await?;
```

**Exercise 2.** The cached style guide should have a time to live of 1 hour. What changes?

*Answer.* Only the argument. Replace `CacheControl::ephemeral()` with `CacheControlEphemeral::new().ttl(CacheControlEphemeralTtl::OneHour)`.

**Exercise 3.** A colleague searches the thinking config for a way to request high effort. Where should they look?

*Answer.* In the output config: `params.output_config(OutputConfig::new().effort(EffortLevel::High))`, with both types imported from `anthropic::types::messages`. Which effort settings are accepted depends on the model.

**Exercise 4.** A file imports `BetaMessageParam` from `anthropic::types::beta::messages` and `MessageCreateParams` from `anthropic::types::messages`, then calls `client.beta().messages()`. Find the mistake.

*Answer.* The beta client takes the types in `anthropic::types::beta::messages`. Most of them are easy to spot by their `Beta` prefix, but the beta `MessageCreateParams` has none, so the file picked up the stable type of the same name. Both imports should come from the beta module.